**Troubleshooting a coordinator and its subagents in Claude Managed Agents (Python SDK)**

These entries cover multiagent sessions in the Claude Managed Agents beta, where a coordinator agent on the primary thread hands tasks to subagents that run on other session threads.

**Symptom: the stream goes quiet after the coordinator delegates.**
Silence on the session-level stream does not mean that the subagent has stalled. That stream previews generated text for the primary thread alone, and a subagent's output surfaces there only after its full turn is buffered, so a long task looks like dead air until it ends. To see the work as it happens, open the subagent's own thread stream and pass `event_deltas`, the same parameter that the session-level stream accepts. The subagent's text then previews in real time on that thread.

**Symptom: the SDK calls for the newer features do not work.**
Check the installed version of the `anthropic` package. Three features depend on `anthropic>=0.118.0`: `event_deltas` on thread streams, `initial_events` on `sessions.create`, and `model.effort`. Upgrading resolves a version that is too old:

```
pip install -U "anthropic>=0.118.0"
```

**Symptom: an effort level chosen for one session changes nothing.**
Effort is the setting for how hard Claude works on each inference call. It takes effect only when it is configured on the agent. A level placed inside a per-session model override is not applied, so move it into the agent's `model` object, as in `model={"id": "claude-sonnet-5-5", "effort": "high"}` on `client.beta.agents.create`.